Absent data takes different forms depending on where a Safety Case is read. In a Safety Case file in your own cloud bucket, the reason in a case's status may be `null`, and a transcript with no user profile ID has no key for it at all. In the Safety Cases API, Anthropic's beta addition to the Compliance API, every closed case has a reason, and the ID is `null` when none exists or the message is over 28 days old. The fields involved are `status.reason` and `transcripts[].user_profile_id`.